A developer at a print shop has an agent that operates layout software by viewing the screen and moving the mouse. It runs on Claude Sonnet 5.5 through Amazon Bedrock. When she sends the same tool definition through Google Cloud, the request returns a 400: `'claude-sonnet-5-5' does not support tool types: computer_20251124.`

The platform explains the difference. Amazon Bedrock still accepts the earlier `computer_20251124` tool for Claude Sonnet 5.5, while the Claude API and Google Cloud both reject it for that model. On those two platforms, the `tools` entry should be declared as:

```
{type: "computer_toolset_20260801"}
```

Her Bedrock deployment of Claude Sonnet 5.5 can keep the earlier tool type, and the Google Cloud deployment needs the new declaration.